# How to set up a self-hosted sandbox for Claude Managed Agents

A self-hosted sandbox runs an agent's tools on your own infrastructure. Four steps get one into service.

**1. Create the environment.** In the Python SDK, environments are created under the `client.beta` namespace:

```python
client = anthropic.Anthropic()

environment = client.beta.environments.create(
    name="self-hosted", config={"type": "self_hosted"}
)
```

The result has an ID of the form `env_...`. Nothing else belongs in `config`. It has no sub-fields for pools, capacity or networking, since those are yours to manage.

**2. Generate an environment key.** Open the environment's page in the Console and generate the key there. It looks like `sk-ant-oat01-...`. Give it to the worker through the `ANTHROPIC_ENVIRONMENT_KEY` environment variable.

**3. Run a worker.** The worker is the process that fetches work from Anthropic and executes the tools. There are two ways to start one: call `EnvironmentWorker.run()` from the SDK, or run `ant beta:worker poll` from the CLI. The SDK class is the primary path. It packages polling, dispatching and tool execution into a single loop, and `.run()` keeps that loop going until it is cancelled. The worker reaches Anthropic by long-polling the work queue over outbound connections, and Anthropic does not connect in to your network.

**4. Point sessions at the environment.** Sessions reference `environment_id=env_...` in exactly the way they do for a cloud environment.